**How do I stop Claude Code upgrades from reaching developers behind our gateway before I've tested them?**

Pin the version. Part of Claude Code's behavior is built into each release rather than configured at your LLM gateway, so an upgrade can shift how things work even when the gateway is unchanged. A pin lets you choose the timing. There are two ways to set one:

- `requiredMaximumVersion` keeps developers on a Claude Code version you have tested.
- `DISABLE_UPDATES` is the alternative if your organization distributes Claude Code through its own channel.

When you're ready to move forward, read the new release's changelog entry and test that release against the gateway, then raise the pin.